How much damage an attacker can do, and how much stands in the way, decides a vulnerability's rating in CLAUDE-SECURITY-RESULTS.md; how sure the scan is of the finding does not. A severe flaw with no obstacle rates CRITICAL, and the same severity behind a single real hurdle rates HIGH. Bounded impact, or serious impact that needs several conditions, is MEDIUM. Limited impact that is demanding to exploit is LOW. This scale comes from `report-spec.md`, the report spec of the Claude Security plugin for Claude Code.